**All I want is token usage and a record of each Claude request. Which OpenTelemetry option is enough?**

Either one. SDK tracing (spans from the Anthropic SDK) and API tracing (spans from the Claude API) each show these four things, and so does running both together:

- Messages API requests
- Message Batches API requests
- Sessions API requests
- Token usage

Since that baseline is shared, decide on other grounds. SDK tracing needs no permission but covers only clients that use the Anthropic SDK. API tracing covers any client, requires the Admin permission, and is supported on the Claude API, Claude Platform on AWS, and Claude Models on Google Cloud (Anthropic managed).